# Briefing: Questions and Answers on interview-prep

**What is interview-prep?** It is a skill in the human-resources plugin, published in Anthropic's GitHub repository anthropics/knowledge-work-plugins. The skill builds structured interview plans, complete with competency-based questions and scorecards. Its purpose is consistent and fair evaluation of candidates.

**When does it come into play?** The skill is written for any moment when a user is preparing to interview candidates. Four phrases are also listed as triggers: "interview plan for", "interview questions for", "how should we interview" and "scorecard for". A request that asks for a "scorecard for" a particular role therefore matches the description just as a request for a full plan does.

**How many competencies does a plan cover?** Claude is told to define 4-6 key competencies for the role. Problem-solving, leadership, communication and technical skills are given as examples of what those might be.

**What kinds of questions does it supply?** The question bank has three kinds of entry per competency. There are 2-3 behavioral questions, in the style of "Tell me about a time...". There are 1-2 situational questions, in the style of "How would you handle...". Follow-up probes complete the set, and the skill gives no number for them.

**How do interviewers reach a conclusion?** The plan includes a debrief template for that purpose. It gives interviewers a structured format for sharing their findings and making a decision.